SDK calls to the dream, session and memory store endpoints of Claude Managed Agents go out with the correct beta header already set, because the SDK picks it for each call. Dreams are research preview jobs that rebuild an agent's memory store, and their endpoints require `dreaming-2026-04-21`. In this Python SDK example, canceling and archiving a dream needs no header argument:

```python
client.beta.dreams.cancel(dream.id)
client.beta.dreams.archive(dream.id)
```

The same holds for session calls (`managed-agents-2026-04-01`) and memory store calls (`agent-memory-2026-07-22`).